Context editing removes and compaction summarizes. Both manage context within a session for long-running Claude API agents, but they answer different conditions. Context editing suits context that has gone stale over many turns: it clears old tool results and thinking blocks according to configurable thresholds and writes no summary. Compaction suits conversations likely to reach or exceed the context window limit: it summarizes earlier context, server-side, into a compaction block.